A comic-book shop's inventory system is split over two GitHub projects, the storefront and the back office. Its maintainer assumes that each project needs a reviewing agent of its own, because he expects the repository address to be part of the agent's definition.

In the Claude Managed Agents code-review setup over cURL (beta header `managed-agents-2026-04-01`), it isn't. The `POST /v1/agents` body holds `name`, `model` (here `claude-opus-5-6`), `system` and `tools`. The repository, its token and its branch belong to the `resources` array of `POST /v1/sessions`:

```json
{
  "agent": { "type": "agent", "id": "agent_abc123", "version": 1 },
  "environment_id": "env_abc123",
  "async_tools": { "type": "enabled" },
  "resources": [
    {
      "type": "github_repository",
      "url": "https://github.com/owner/repo",
      "mount_path": "/workspace/repo",
      "authorization_token": "ghp_...",
      "checkout": { "type": "branch", "name": "feature-branch" }
    }
  ]
}
```

He creates the reviewer first, since a session needs an existing agent, and then states which project to mount when he starts a session.